**Syntax for switching on the disabled browser members?** *TypeScript and Python, please.*

In Claude's beta browser toolset, `javascript_exec` and `file_upload` start disabled. Enable them in the constructor's `configs`, and pass an approval callable as `confirm`. Below, `MyBrowser` is your driver class implementing the member, and `confirm` is your callable:

```python
browser = MyBrowser(
    backend,
    configs={"javascript_exec": {"enabled": True}},
    confirm=confirm,
)
```

```typescript
const browser = new MyBrowser(backend, {
  configs: { javascript_exec: { enabled: true } },
  confirm
});
```

Omit `confirm` and the constructor raises a configuration error. TypeScript accepts `confirm: null` without that error, but the SDK then refuses every call to every member. `file_upload` additionally needs a file policy, and `javascript_exec` should stay off unless egress rules limit outbound connections to the hosts the task needs.